"Agents" is the last module before the final assessment in the Claude Academy course "Claude with Amazon Bedrock". Its lessons cover Claude Code in action, enhancements with MCP (Model Context Protocol) servers, parallelizing Claude Code and automated debugging. Two lessons are devoted to Computer Use, titled "Computer Use" and "How Computer Use works", and the module ends with qualities of agents.